Ten business days to acknowledge receipt and 45 calendar days to respond substantively are the deadlines for a consumer request, with another 45 days available if notice is given. The first deadline is counted in business days and the second in calendar days. These response timelines for the California Consumer Privacy Act / California Privacy Rights Act (CCPA / CPRA) are given by `compliance-check`, a skill in Anthropic's legal plugin for in-house teams.